Two services at a secondhand bookstore are being merged into one blurb writer. Both call the Claude API over plain HTTP, but they carry the secret in differently named headers, and the merged code currently attaches both.

One service uses `Authorization: Bearer YOUR_API_KEY`. The other uses `x-api-key`, which is the legacy header for sending a Developer API key in a direct HTTP request. The Claude API accepts `x-api-key` as an alternative to `Authorization`, so neither original service was wrong. A request should send only one of the two, though, so the merged code has to drop a header. Keeping `Authorization` gives this request:

```http
POST /v1/messages
Authorization: Bearer YOUR_API_KEY
anthropic-version: 2026-10-21
content-type: application/json
```

Keeping `x-api-key` is also valid, as long as `Authorization` is removed.